After a run of variants, an engineering manager asks for proof that the master model of his pump cover is still as his team left it.

Step 7 of the prior-model procedure in Claude for Manufacturing (`adapt-prior-model.md`) supplies the check. At step 1, Claude records the version number of the prior model, the existing one the run starts from. At step 7, it reads that number again, read-only, and confirms that it is the same.

Should the number have moved, Claude is told to stop and tell the user at once, naming the model and both version numbers. The skill never rolls anything back: restoring an earlier version is the user's call, made in Fusion. The file adds that this untouched-check call has not been run through the connector in the repository.